**When Claude needs actual files to do the job**

Written directions sometimes fall short, and Claude needs a real file to consult or to use in its output: a logo, a policy guide, a database schema, a spreadsheet with formulas, a CSV lookup table, an audio sample. You supply such items as uploads during skill creation, and Claude chooses between folding the guidance into SKILL.md, the skill's instruction file, and packaging it as a reference file. In Claude Skills, these files are called reference materials and assets.